**Code review: a Java job that reads Claude message batch results**

The change under review waits for a batch from the Message Batches API, Claude's asynchronous route for Messages API requests, and stores each answer. It uses the Java SDK. Three things need to change.

**Comment 1: status comparison.** The wait loop has this condition:

```java
while (batch.processingStatus() != MessageBatch.ProcessingStatus.ENDED) {
```

`ENDED` looks like an enum constant, but `processingStatus()` returns a class, and `!=` compares object references. Use `equals`:

```java
while (!batch.processingStatus().equals(MessageBatch.ProcessingStatus.ENDED)) {
```

**Comment 2: matching by position.** The job keeps a counter and assumes that the fifth result answers the fifth request. Batch results arrive in any order, so that assumption can attach answers to the wrong records. Every result carries the label assigned at creation, available as `response.customId()`, and that label should be the key.

**Comment 3: only success is handled.** A result has four possible outcomes: succeeded, errored, canceled and expired. The job ignores three of them. This version covers all four and closes the stream through try-with-resources:

```java
import com.anthropic.core.http.StreamResponse;
import com.anthropic.models.messages.batches.MessageBatchIndividualResponse;

try (StreamResponse<MessageBatchIndividualResponse> results =
        client.messages().batches().resultsStreaming(batch.id())) {
    results.stream().forEach(response -> {
        String id = response.customId();
        response.result().succeeded().ifPresent(ok ->
            ok.message().content().forEach(block ->
                block.text().ifPresent(text -> System.out.println(id + ": " + text.text()))));
        response.result().errored().ifPresent(failed ->
            System.out.println(id + ": " + failed.error().error()));
        response.result().canceled().ifPresent(canceled -> System.out.println(id + ": canceled"));
        response.result().expired().ifPresent(expired -> System.out.println(id + ": expired - resubmit"));
    });
}
```

Please also record the IDs from the `expired()` branch. Those requests have to be resubmitted to get an answer.